After a blind test of two document-handling skills, Priya, a technical writer, sees that output "A" won. Because the labels are only letters, she wants to know which folder on disk produced the winner and what reason was given.

The skill-creator plugin in anthropics/claude-plugins-official answers this in `analysis.json`, the post-hoc analyzer's output. Its `comparison_summary` object has four fields, shown here with the schema's sample values:

```json
"comparison_summary": {
  "winner": "A",
  "winner_skill": "path/to/winner/skill",
  "loser_skill": "path/to/loser/skill",
  "comparator_reasoning": "Brief summary of why comparator chose winner"
}
```

The `winner` field carries the letter, while `winner_skill` and `loser_skill` give the paths to the winning and losing skills. For the reason, Priya reads `comparator_reasoning`, a brief summary of why the comparator (the blind judge of the two outputs) chose that winner.